Every month, a software agency invoices its clients for the Claude usage of the chatbots it hosts. Each client's contract names one model, so the invoicing script applies that model's prices to everything. Some conversations, though, were answered by a second model after the first declined.

Those requests went through server-side fallback, a beta on the Claude Messages API in which the API retries a refused request on another model within the same call. Each attempt is billed at the prices of the model that ran it, so one price list per client doesn't describe these calls.

The response lists the attempts in `usage.iterations`, each with its `model` and token counts, and a `fallback_message` entry means a fallback model ran. In Python, given such a `response`:

```python
for attempt in response.usage.iterations:
    print(attempt.type, attempt.model, attempt.input_tokens, attempt.output_tokens)
```

The script should price each entry by its own model.